**Decision guide: is "Introduction to Evals" the right Claude Academy course for you now?**

An eval is a test on your own cases that produces a number to decide from. These four questions show whether the Claude Academy course "Introduction to Evals" fits your situation.

**Do you have a working prompt but no graded eval?** That combination describes the intended learner.

**Does your prompt run as a single call to the Messages API?** The lessons stay with prompts of that kind. If you need to evaluate an agent, the course does not cover it. It does not measure latency either, so it will not tell you how fast responses arrive.

**Can you call the Messages API and read the response?** If you can, you may start directly. If you cannot, take Claude Platform 101 first and then return.

**Can you read Python and a little YAML?** The course's code is Python, with one addition: the lesson titled "Evals in production" includes a single GitHub Actions workflow written in YAML. Reading ability in both is sufficient. That same lesson takes for granted that you know pull requests and CI (continuous integration) checks.

| Your situation | What to do |
|---|---|
| Working single-call prompt, no graded eval, comfortable with the Messages API | Start the course |
| Cannot yet call the Messages API and read its response | Take Claude Platform 101 first |
| Need to evaluate an agent or measure latency | The course does not address this need |
| Read Python and YAML but rarely write them | Reading is enough |